The `tools` field inside an `mcp_toolset` is an optional array that carries a pinned copy of a Model Context Protocol (MCP) server's tool list. It is separate from the request's top-level `tools` array, which contains the toolset itself. In the Claude Messages API's beta MCP connector, pinning requires either the `mcp-client-2026-09-15` or the `mcp-client-2026-11-21` beta header; `mcp-client-2025-11-20` does not support it. Send only one MCP beta header, and pick one that your platform accepts.